A bug report for a poetry-workshop app says that a stanza flickered oddly while it was being typed out yesterday evening. To reproduce the glitch, the developer pulls the conversation's stored events, expecting to find each fragment, and sees only finished messages.

That result is normal for Claude Managed Agents. The typing effect is driven by event deltas (beta, header `managed-agents-2026-04-01`): `event_start` announces an upcoming event, and `event_delta` carries incremental text. These two event types are never persisted and exist only on the live stream. They are absent from the session's event history at `GET /v1/sessions/{session_id}/events`, and equally absent from every session thread's event history.

Yesterday's fragments cannot be re-requested, so the history can confirm only the final wording in the buffered `agent.message`. To debug future flickers, the app has to log the preview events itself as they arrive on the open, opted-in connection.